**My backend hands the browser a token for the Zoom Video SDK for Web. Which join argument takes it, and does anything else have to line up with it?**

The token goes in the second argument, `signature`, which is the Video SDK JWT (JSON Web Token) from the server. The video-sdk skill of the partner-built Zoom plugin, in Anthropic's knowledge-work-plugins repository, gives the call as follows:

```javascript
await client.join(topic, signature, userName, password);
```

One other argument has to match the token: `topic`, the session name, must equal the `tpc` value in the JWT. If you join with the topic `'my-session'`, the token's `tpc` has to be `my-session` too. Of the remaining two, `userName` is the display name for the user and `password` is an optional session password.